The database behind a stock-photo site has one true-or-false column, "worked," for each keyword list that Claude was asked to write in a bulk run. Before wiring it up in C#, the developer wonders whether two values describe everything that can happen to a request.

They don't. An item read from a Message Batches job with `ResultsStreaming` in the Anthropic C# SDK has one of four outcomes, and `item.Result` offers a check for each:

- succeeded: `TryPickSucceeded`
- errored: `TryPickErrored`
- canceled: `TryPickCanceled`
- expired: `TryPickExpired`

A column that holds four values records the outcome without merging three of them into "false." The checks work as conditions, for example `if (item.Result.TryPickSucceeded(out var ok))`, after which `ok.Message.Content` holds the reply. The row to update is found through `item.CustomID`, the label given to the request at submission, because results can come in any order.